**Q: What does "finished" look like for the state Medicaid policy crawl in Anthropic's fraud-detection skill, and what is planned for the configs afterward?**

`state-policy/CRAWL.md` (fraud-detection skill, healthcare plugin, anthropics/healthcare) sets the output target at 51 `<state>.json` configs plus a filled `STATES.md` checklist. Once those exist, the script `fetch-reference.js` gets one `state-policy` handler. That single handler reads `state-policy/*.json` and fetches each `docs[].url`, the PDF link recorded for each policy document, to this path:

```
data-cache/reference/<q>/policy/<state>/<slug>.{pdf,txt}
```

The work is therefore split in two: the crawl loop records links in the configs without downloading any PDFs, and the `fetch-reference.js` handler does the fetching.